An intern on a comic-lettering tool asks why the agent's requests carry labels ending in dates, and whether those labels are only for the team's own tracking. The agent is meant to remember each series' font choices.

The labels are beta headers. On Claude Platform, a beta header gives access to experimental features and new model capabilities before they become part of the standard API. The font recall relies on Claude Managed Agents memory stores, which are in beta on every model and have a required header.

Two values matter here. `agent-memory-2026-07-22` goes on memory store calls on the Claude API, Claude Platform on AWS, and Claude Models on Google Cloud (Anthropic managed). `managed-agents-2026-04-01` goes on session endpoints, and on memory store requests on Amazon Bedrock. On the first three platforms, sending both on a memory store call returns a 400 error.